**`NotebookEdit` tool in the TypeScript Agent SDK**

`NotebookEdit` edits cells in Jupyter notebook files. `NotebookEditInput` has two required strings, `notebook_path` and `new_source`. The remaining fields are optional: `cell_id` is a string, `cell_type` is `"code"` or `"markdown"`, and `edit_mode` is `"replace"`, `"insert"` or `"delete"`.

```typescript
type NotebookEditInput = {
  notebook_path: string;
  cell_id?: string;
  new_source: string;
  cell_type?: "code" | "markdown";
  edit_mode?: "replace" | "insert" | "delete";
};
```